A freshly installed Discord bot connected to Claude Code answers its first DM with a pairing code even though nothing has been configured yet. The reason is the fallback of the Discord plugin (anthropics/claude-plugins-official): a missing config is treated the same as the `pairing` policy with empty lists, which leaves no approved senders and makes whoever writes first an unknown sender. The file that the plugin looks for, and where it keeps all of its access state, is `~/.claude/channels/discord/access.json`.